**We already have two Owners assigned directly by name in Claude Enterprise. I take it we're safe to switch on IdP role mappings, since direct assignment protects us?**

Not on its own. Once identity provider (IdP) role mappings are on, a direct role assignment alone won't restore your access. Before you save the mapping, add those same people, at least two of them, to the group that is mapped to Owner.

If access is lost after mappings are on, only the Primary Owner can restore it, because the Primary Owner is never auto-removed. Direct assignment by name is the right protection for organizations without IdP role mappings; with mappings, membership in the Owner-mapped group has to be in place first.